**What happened to a Claude Code Security finding?**

The handling of Claude Code Security vulnerability findings can be followed through the compliance activity feed, which the Compliance API serves at `GET /v1/compliance/activities`. Four changes share one type: dismissing, restoring, marking fixed and reopening a finding are each logged as `claude_code_security_vulnerability_updated`. Creating a Claude Code remediation session for the finding is logged as `claude_code_security_vulnerability_fix_session_created`. Permanent removal has its own type, `claude_code_security_vulnerability_deleted`.